A tour operator already automates booking websites with Claude and is now adding a desktop itinerary program. The developer intends to keep one shared constant for the message that says a step was skipped, perhaps reworded to suit both.

Two constants are needed. The browser use tool has its own halt text, and the computer use tool (`computer_toolset_20260801`) on the Claude API prescribes a different sentence that must be reproduced exactly. When a model such as `claude-opus-5-6` sends several desktop actions in one turn and one fails, each action after it goes unrun and is answered like this:

```json
{
  "type": "tool_result",
  "tool_use_id": "toolu_01Xf5W1sD8Q9aBcJ7kLmN2pQ",
  "toolset_name": "computer",
  "is_error": true,
  "content": "Not executed: an earlier computer action in this turn failed."
}
```

Only `tool_use_id` changes from one skipped action to the next. The action that actually failed gets a description of what went wrong instead.